**Where does the chief of staff agent in the Claude cookbooks keep its test slash command, and how is it labeled?**

It lives in a Markdown file. In Anthropic's claude-cookbooks GitHub repository, the `claude_agent_sdk` folder holds the `chief_of_staff_agent` example, and that example defines a custom slash command in `.claude/commands/slash-command-test.md`. The file opens with YAML frontmatter, the block of metadata between two `---` lines, which sets two fields:

```yaml
---
name: slash-command-test
description: example of how a slash-command works
---
```

The `name` field is `slash-command-test`, matching the file name without its `.md` extension. The `description` field reads `example of how a slash-command works`, which marks the command as a demonstration of the mechanism. From the root of the repository, the full path is `claude_agent_sdk/chief_of_staff_agent/.claude/commands/slash-command-test.md`.